**`pathPattern` entries**

`pathPattern` is a source type for the Claude Code managed setting `strictKnownMarketplaces`, which allowlists where plugin marketplaces may come from. It holds a regular expression that Claude Code tests against the `path` of `file` and `directory` sources.

```json
{
  "strictKnownMarketplaces": [
    { "source": "pathPattern", "pathPattern": "^/opt/approved/" }
  ]
}
```

Because the expression can match at any position in the path, it should begin with `^` when the goal is to pin a directory prefix, as this example does for `/opt/approved/`.